**Two hosts, one fingerprint: did we lose a CA?**

*While listing certificate authorities for a compromise check on our Claude Enterprise MCP tunnel, I expected one CA per machine. We added a host to the deployment a while back, and I can only account for one CA. Should I be worried?*

One CA is what you should expect there. An added host uses the CA of its first host, so the pair contributes a single fingerprint to the list that the Owner compares with **Certificates** on the tunnel's page.

The added host still matters for the check. If a CA replacement failed or isn't finished, or a CA was lost, and the proxy on that host might still serve the old server certificate, add the old fingerprint from your records.